**One home-built check, used by many repositories**

A data engineer named Farah wrote a custom check that several teams' review rules now depend on. Each team copied her folder into its own repository, and the copies have drifted apart.

In Claude Approvals, such a check is a custom classifier, something a rule's condition can read, and it can be shared. Farah saves it in the config repository's `.claude/classifiers/<name>/` folder and merges it there first. Another repository's policy file then refers to it as `org/<name>`. A classifier saved in `.claude/classifiers/migrations/` becomes `org/migrations` in other repositories, while the organization policy itself can reference it as `repo/migrations`.

If Farah later retires the classifier, she removes the references to it before deleting it. Otherwise Approvals refuses the policy files that still name it.